**Decision guide: what a Slack data question calls for in Anthropic's Claude Tag agent**

Anthropic's data team reported in August 2026 that it had given its Claude Tag analytics agent several resources. A knowledge skill (a skill is a markdown file of instructions) covers tables and the semantic layer. Additional analytics or runbook skills include forecasting, cohort and retention analysis, funnel analysis, charting and analytical writing. The team wrote these down because such conventions usually stay in someone's head, and documenting them lets Claude apply them with a data scientist's consistency. Different questions draw on different resources.

**If the question is a projection**, such as "can you forecast where this lands at month-end?", the forecasting skill is the relevant one. It explains when and how to fit a simple trend and which seasonality assumptions to make. It also says when to refuse because the series is too short or too noisy.

**If the question is about retention**, the cohort and retention analysis skill holds the standard cohort definitions and the retention curve template reported to leadership. It lists gotchas that trip up naive implementations, including left-censoring and survivorship.

**If the question asks why a metric moved**, skills may not be enough, because the explanation often sits in Slack threads, incident trackers, release notes and docs instead of the data model. The agent can search Anthropic's internal knowledge index of documents, discussions and events for context from the same period, such as an incident opened that morning, a feature flag that flipped, or a competitor announcement shared in a channel.

**If the question needs raw event streams, staging schemas or a personal sandbox**, the agent says so rather than guessing. Its warehouse service account reads only the semantic layer's output tables and the curated marts that feed them. The team considers this the right user experience because data outside the governed layer hasn't been validated.